`mcp-tunnel` is the name that the Kubernetes setup steps give a Claude Enterprise MCP tunnel install. Pick a different name that still contains `mcp-tunnel` if a tunnel stack already runs in that namespace, if you want another release name, or, with Argo CD, if an Application or an earlier install's namespace has the name. The Argo CD case doesn't apply when you reuse your files after a compromise. A reused name can replace the running stack. Whichever name you choose replaces `mcp-tunnel` in every step and command for that install, namespace included.